A paralegal at a manufacturer has a folder of PDF contracts, a few saved emails and some Word memos for a supplier dispute, while most of the correspondence still sits in the company's Outlook mailboxes. She wants one timeline from all of it.

The `/chronology` skill in Anthropic's litigation-legal plugin (GitHub repository anthropics/claude-for-legal) covers both kinds of material in Step 2, "Pull + read." PDFs, emails saved as .eml, .docx files and .txt files are read directly. Gmail and Outlook archives depend on an MCP connector, a link between Claude and an outside service. If one is authenticated, the archive is queried by date range plus counterparty or key terms. If not, she exports the relevant threads to a folder so they can be read as files.